**Q: I have to summarize SEP-2207 for a security review. Is it only about convenience, or does it claim real security gains?**

It claims two. SEP-2207 is the Model Context Protocol (MCP) proposal on refresh token guidance, created 2026-02-04, with Final status. Its first stated benefit is reduced token leakage risk: when refresh tokens are not issued to clients that don't advertise support for them, there is less chance of long-lived tokens being stored insecurely. The second is defense in depth, because a risk-based assessment step gives Authorization Servers the flexibility to implement additional security controls. Your review should also mention the proposal's caveat that client metadata is self-reported and may not be sufficient on its own. Treat the current MCP specification, not the SEP, as the authoritative requirements.